# Say this, not that: describing agreements and coverage for Claude in Microsoft Foundry

Loose phrasing about calls to Claude through Microsoft Foundry often drops a condition. Each pair below replaces an inaccurate sentence with an accurate one.

**Not:** "Foundry is Microsoft's product, so only Microsoft's terms matter."
**Say:** "Microsoft's terms apply to the use of Foundry, and Anthropic's data use terms apply to the calls too. Anthropic's are in the Commercial Terms of Service (https://www.anthropic.com/legal/commercial-terms) and the Data Processing Addendum (https://www.anthropic.com/legal/data-processing-addendum)."

**Not:** "A negotiated Anthropic agreement always replaces those documents."
**Say:** "It replaces them for these calls when it covers Foundry."

**Not:** "Legacy zero data retention (Legacy ZDR) depends on choosing the right hosting option."
**Say:** "Under Hosted on Azure and Hosted on Anthropic alike, Anthropic's data use terms apply and eligible customers can ask for Legacy ZDR, subject to Anthropic's approval."

**Not:** "One Business Associate Agreement (BAA) is all that HIPAA readiness requires."
**Say:** "HIPAA readiness, the arrangement for protected health information (PHI), requires a BAA with Anthropic and the HIPAA configuration enabled on the Azure subscription. Deployments hosted on Azure also require a BAA with Microsoft."

**Not:** "With those requirements met, Claude Code is covered too."
**Say:** "Claude Code through Microsoft Foundry remains outside HIPAA readiness, so PHI must stay out of those sessions. Other exclusions exist and should be checked before any PHI is sent."